A restaurant owner wants an app for scheduling staff shifts, but she has no developers and can't write code. She wonders whether a tool exists for someone like her. Base44 is built for this case. Anthropic's July 15, 2026 customer story describes it as a vibe-coding platform that allows anyone, regardless of technical ability, to build full stack applications and websites. Its customers range from small businesses with no developers to companies using it to build full SaaS products. Yoav Orlev, who runs product at Base44, names a digital storefront and a shift-management application for restaurant staff as things small businesses can build there when they otherwise lacked the time, budget, or knowhow. His team's mission is to keep widening the product's capabilities while keeping it usable for everyone.